The executive-briefing skill in Anthropic's claude-agent-sdk-demos repository tells Claude to always indicate a confidence level in its briefings, using one of three labels. HIGH CONFIDENCE means multiple reliable sources and verified data. MEDIUM CONFIDENCE means good sources but some gaps. LOW CONFIDENCE means limited data or emerging information. The skill calls these labels confidence indicators.